# Design note: where the Entra ID credential lives in Claude Desktop on 3P with Microsoft Foundry

In-app Entra ID sign-in gives each user their own identity toward Microsoft Foundry. Once sign-in completes, Claude Desktop closes the sign-in page and keeps the user signed in. What the app retains depends on the flow chosen in `inferenceFoundryAuthFlow`, which accepts `device-code` (the default), `browser` or `broker`.

## The app holds the token: device-code and browser

For these two flows, Claude Desktop keeps the refresh token and encrypts it with the operating system's secure storage, which is Keychain on macOS and DPAPI on Windows. The token is the same in both flows and belongs to the same app registration. An administrator can therefore change a fleet from `device-code` to `browser`, or back, and the change alone does not make users sign in again.

## The operating system holds the credential: broker

The broker flow uses the OS identity broker, meaning Web Account Manager on Windows or Company Portal on macOS. The credential stays with that broker. Claude Desktop records nothing more than a reference to the account that signed in.

## When silent renewal stops

Both designs end in the same prompt. If the credential can no longer be renewed silently, the app displays **Sign in again**, and clicking it reopens whichever sign-in flow is configured. The trigger differs by flow:

- With device-code and browser sign-in, the stored refresh token has expired or has been revoked.
- With broker sign-in, the broker is no longer able to renew the token silently.